**Shrinking long history without wrecking the cache**

*To keep requests lean, my code drops the oldest message on every turn before calling the Claude API. Smaller prompt, faster response, right? Our cache reads look terrible, though.*

The trimming explains it. Removing old messages edits history already sent, so client-side trimming on every turn restarts the prompt cache on every turn.

Where history has to shrink, use a server-side option. Context editing clears older content on the server, and server-side compaction summarizes it. Each restarts the cache only when it actually clears or summarizes, so the turns in between can keep reading the cache. With context editing, clear enough at once to make each restart worth it, and check on your eval that the model still recalls what the task needs.